**Estimating the manual work per client for an EFS storage script**

Suppose you are asked to script customer-owned storage on Google Cloud Storage for many workspaces. The feature belongs to Enterprise Frontier Safeguards (EFS), which is in beta, and the script talks to the Admin API with an `org:admin` access token. How much header handling falls to you depends on the client.

| Client | Credential and `anthropic-version` | `anthropic-beta` on External Storage requests | `anthropic-beta` on workspace requests that set `inference_data_privacy` |
|---|---|---|---|
| cURL | You write them | You write it | You write it |
| `ant` CLI | Automatic | Automatic | You pass it |
| Anthropic SDKs | Automatic | Automatic | You pass it |

An External Storage is the API's record of your bucket. The last column covers attaching storage to a workspace and detaching it.

For cURL, the values are fixed across the whole setup. Each request carries `anthropic-version: 2026-10-21` together with `anthropic-beta: efs-2026-10-01`, alongside the authorization header.

With an SDK, most of that disappears, but the last column remains your job in every language: Python, TypeScript, C#, Go, Java, PHP, Ruby, and Rust. Attach and detach code gives the SDK the value `efs-2026-10-01` explicitly, since the SDK won't add the header to those requests.

Rust adds one task before any request is written. The SDK's Admin API methods have to be turned on, which this command does:

```bash
cargo add anthropic --features admin
```